Each library in a regional network gets its own Claude workspace for a catalogue assistant, and the developer wants one function that points any of them at the network's Amazon S3 bucket.

The Admin API does this for customer-owned storage in Enterprise Frontier Safeguards (EFS, in beta). Send `POST /v1/organizations/workspaces/{workspace_id}` with `inference_data_privacy.safeguards_storage` set to type `external` and the bucket's ID. The Claude Console calls this field **Sealed Safety Data storage**. In Python:

```python
import anthropic

client = anthropic.Anthropic()

workspace = client.beta.organization.workspaces.update(
    "wrkspc_01JwQvzr7rXLA5AGx3HKfFUJ",
    inference_data_privacy={
        "safeguards_storage": {
            "type": "external",
            "external_storage_id": "estrg_01SDCCSbTxrXDpWc1phhtcfK",
        },
        "human_review": {"type": "disabled"},
    },
    betas=["efs-2026-10-01"],
)
```

On success, the bucket's status becomes `active`, although the attach doesn't take effect right away. Check the key's organization first, since the first successful attach ties the bucket to it, and the tie should be treated as permanent.